Season after season, a beekeeping cooperative's assistant should remember each member's hive notes. The developer already runs the agent's tools on an iMac in the co-op office, has confirmed `/bin/bash` is present, and assumes the machine is ready for long-term recall too.

It isn't ready yet. In Claude Managed Agents (beta, header `managed-agents-2026-04-01`), memory stores hold such memories, and a self-hosted worker keeps a local copy of each attached store under `/mnt/memory/<store>/` while it handles a session. Memory stores add requirements of their own to the worker host, on top of the base list of Linux or macOS with Bash at `/bin/bash`.

Meeting the base list therefore doesn't settle the question. On macOS in particular, the host has to be prepared for memory stores before they can be used, so the developer should complete that preparation on the iMac before attaching a store to any session.